# Design note: how an application should react to CMEK key errors

An application that calls Claude from a workspace using a customer-managed encryption key (CMEK) depends on Anthropic being able to use that key. When it can't, requests fail with one of three errors, and the application should sort them by status.

| Code | Status | Meaning | Application response |
| --- | --- | --- | --- |
| `cmek_key_unreachable` | 503 | Anthropic couldn't reach the key | Retry |
| `cmek_key_disabled` | 400 | The key management service refused Anthropic's call | Alert the key's owner |
| `cmek_key_network_blocked` | 400 | Network access controls blocked the request | Alert whoever owns the network rules |

**Retry path.** The 503 message begins, "The workspace's customer-managed encryption key could not be reached. Try again shortly." Retrying is the right first move. If the error continues, someone should check that the key is available in the key management service or contact Anthropic support, so the retry loop should escalate to a person.

**Alert path.** The 400 errors need their cause fixed. For `cmek_key_network_blocked`, the alert should say that the key may be healthy. A KMS firewall or IP allowlist is stopping the request, and the remedy is to allow Anthropic's published IP addresses in the key management service's network rules. When those rules already look correct, Anthropic support is the next contact.

**Outside the three codes.** A feature that stops working may have no key fault behind it, since CMEK turns some features off. Claude Platform and Claude Enterprise each have their own list. A CMEK problem that matches no documented cause goes to the Anthropic account team.